**Read the requirements, or ask the account team?**

Which of your customers have to be eligible? The place to look depends on the service. Offering zero data retention (ZDR) on certain models means asking your Anthropic account team how the eligibility check applies. Offering Enterprise Frontier Safeguards (EFS) through a cloud platform, Claude Platform on AWS included, means starting from the requirements for promptable and non-promptable offerings. Both routes are for an offering whose product reliably limits the instructions to Claude, its output, or both, which makes it non-promptable.